**SSE stream closure as cancellation in SEP-2575**

Closing the SSE response stream is how a Model Context Protocol (MCP) client cancels an in-flight HTTP request under SEP-2575, "Make MCP Stateless", a Final Standards Track proposal created 2025-06-18. An SSE stream is a response delivered as `Content-Type: text/event-stream` instead of a single JSON object. The server MUST treat the closed stream as cancellation of that request. No ambiguity arises, because every request has its own response stream. SEP-2575 records the design as accepted, and the current MCP specification holds the authoritative requirements.